A basic summarization prompt, one that only asks for bullet points on the main ideas and key details, produces no standard, formalized output when it is rerun. The Claude Cookbook guide "Summarization with Claude" makes this observation about its simple Python example, which calls `claude-sonnet-5-5`. With little structure to parse, the summary is harder to read and more difficult to trust, since a reader cannot easily tell whether something was missed. It is therefore trickier to use in a real-world context.